`container`, when present on a `pause_turn` response from the Claude Messages API, has an ID that must go back in the following request. The `pause_turn` stop reason means the loop running server tools reached its iteration limit. Leaving the ID out causes the next request to start a new container, and files from earlier in the turn are lost. With the Anthropic Python SDK:

```python
if response.stop_reason == "pause_turn" and response.container:
    messages.append({"role": "assistant", "content": response.content})
    response = client.messages.create(
        model="claude-opus-5-6",
        max_tokens=4096,
        messages=messages,
        tools=tools,
        container=response.container.id,
    )
```